**Must Cowork be enabled before unified Claude will work?**

*"We have Cowork switched off on our Team plan, so I assume Chat and Cowork unified is off the table until we enable it?"*

That assumption is wrong. The unified Claude experience, shown in Organization settings as Chat and Cowork unified, doesn't require Cowork or Cowork in the cloud to be on.

The setting it does depend on is **Cloud code execution and file creation**. That one must be on for your organization, because longer tasks in the unified experience run remotely rather than on a member's machine.

One group can't use it at all for now: the unified Claude experience isn't available yet for organizations that use zero data retention (ZDR).